**Reading and changing a member's spending cap**

Which limit applies to each member, where does it come from, and how close is the member to it? In a Claude Enterprise organization, `GET /v1/organizations/spend_limits/effective` answers those questions. A single limit is fetched by ID with `GET /v1/organizations/spend_limits/{spend_limit_id}`. A per-user override is written with `POST /v1/organizations/spend_limits` and removed with `DELETE /v1/organizations/spend_limits/{spend_limit_id}`. These four calls make up the spend limits resource of the Claude Enterprise Admin API, which is in public beta and requires an Enterprise plan with usage credits enabled.